**Will members have to reconnect after the OAuth change?**

The answer depends on how you make OAuth work through an MCP tunnel in Claude Enterprise. Reconnecting is certain under the method that keeps URLs in a connector setting, since a new connector has to be added; that method is Tunnel OAuth configuration. Reconnecting is possible but not certain under the method that edits the metadata documents, which also gives every application that validates the `issuer` a changed value; that method is split metadata.